**Decision guide: broadcast or discussion with Telegram Posts Skills - Automations.app**

Telegram Posts Skills - Automations.app is a plugin on the Claude marketplace containing 12 Agent Skills for writing Telegram posts, each with its own name and its own kind of post. Three of them bear on a basic choice, which is whether a message should go out to readers or open a conversation among members.

**If the choice is still open, use `telegram-channel-group-post-brief`.** This skill plans or revises a message brief, meaning the plan for a post. It chooses between a channel broadcast and a group discussion, and it fixes one audience, a purpose, a message format, and an appropriate action, which is either participating or reading.

**If the post tells a channel something, use `telegram-channel-announcement`.** It drafts new text or improves existing text for five kinds of message: a channel announcement, a product update, an event reminder, a service launch, or a breaking operational notice. Its listing says that it works from dated, verified facts.

**If the post asks members to respond, use `telegram-group-discussion-prompt`.** It drafts group discussion starters, community questions, openings for member Q&A, and linked channel discussion prompts. The participation that these drafts invite is meant to be relevant and voluntary.

**If none of the three fits, check the rest of the plugin's range.** Besides briefs, announcements and discussion prompts, the 12 skills cover message formatting, media posts, link digests, polls, pinned guides, offers, moderation notices, corrections, and approval-ready handoffs.